A connector that reaches an MCP server through a Claude Enterprise MCP tunnel depends on five points. When adding it fails or no tools appear, check them in this order:

1. The tunnel client is connected. **Ready** on the tunnel's page doesn't show this.
2. The connector's organization lists the tunnel under **Tunnels**.
3. The tunnel has a certificate.
4. The connector URL's subdomain matches a route in each install.
5. The connector URL includes the MCP server's path, such as `/mcp`.

For a research preview tunnel, these checks apply only on release 3.0.0 or later.